**Reply to a feature request: a "tutor personality" box in a Claude flashcard app**

Thanks for the proposal. You asked for a text box where students tell Claude how to behave, such as "be sarcastic" or "act as my history teacher." I'm declining it for now, and here is the reasoning.

Our flashcard app uses the Claude API and is classed as non-promptable, which means our product enforces limits on what end customers, the students here, can send or see. One condition is that all instructions come from us. A personality box is "custom instructions" under another name. You suggested shipping it switched off by default, but an opt-in version is ruled out too. The same rule covers letting students alter the system prompt or pick Claude's tools.

You also mentioned the deck-title field, where some students already type commands. I want that examined properly. We tried to break our limit before launch, and we owe a fresh attempt each time the model, the prompt or a feature changes. The title field arrived with last sprint's feature work, so a retest is due. Please write down what you try and what happens, since we keep a record of every round.

If the retest shows that titles get past the limit, that is a gap, and we fix it. Should the fix take longer than we can call prompt, we treat the app as promptable in the meantime. Anthropic's page "Requirements for promptable and non-promptable offerings" sets out what a promptable offering requires, so read it before estimating the work.